Operators of a gardening advice service want a dashboard of declined Claude requests. Their live chat streams from TypeScript, and their weekly newsletter is generated in PHP. Both already use the beta client-side refusal fallback middleware, which retries `stop_reason: "refusal"` responses on a list of backup models.

Each SDK offers a different hook. In TypeScript, `betaRefusalFallbackMiddleware()` accepts `onError`, which is called when a streamed refusal reaches the application code. Its `kind` value is `no_credit_token`, `chain_exhausted`, or `request_failed`, which gives the dashboard three categories to count. If `onError` isn't set, the middleware logs the error.

In PHP, `RefusalFallbackMiddleware` accepts `onFallback`, which has no default. It runs before each retry and receives the refused message, the fallback entry about to be used, and that entry's index. So the PHP hook counts retries, while the TypeScript hook counts streamed refusals that got through.